**Can I fork a conversation from a few messages back?**

*Claude went down a path I don't like about ten messages ago. I want to split off from that earlier spot and try another direction. I'm on Max with unified Claude.*

What you're describing is called branching, and it isn't available in the unified Claude experience, where chat and Claude Cowork share a single conversation. You can't branch the conversation from an earlier point there. You can still change course within the conversation: unified Claude lets you stop or redirect Claude while it works, so you can tell it which direction to take when a task heads somewhere you didn't intend.